**If I write a whole unit plan with Claude for Teachers, who owns it? And does it end up as training data?**

You own the outputs, and you keep all rights to the inputs you provide. Anthropic does not use Claude for Teachers inputs or outputs to train its models.

The K-12 terms define two roles. By creating a Claude for Teachers account, you become the "Controller" of the data you submit, meaning you decide how it is used and can access or delete it at any time. Anthropic is the "Processor," handling that data on your behalf and only as you instruct, in order to provide the Claude service.